**Q: Is the stream double-delivering? Each `user.interrupt` or `user.message` I post to a Claude Managed Agents session shows up two times in my event log.**

Both sightings are intended, and they differ in `processed_at`, the ISO 8601 timestamp set when an event finishes processing. For these two client-sent types, the field is `null` while the event is queued behind earlier ones, and it is populated once the agent processes the event. The same event therefore appears once with `null` and once with a timestamp.

One exception applies. A `user.interrupt` sent while the session is paused at its budget is accepted and ignored. It never appears on the stream at all, so client code that waits to see it there will wait for nothing.